# Memo to a multi-language team that provisions agent credentials

**Subject:** environment variable credentials on our self-hosted Claude Managed Agents server

Our Java, PHP, C# and Go services will all create environment variable credentials. With one of these, an agent's commands call a service while the sandbox keeps only a placeholder, and the egress gateway (`cma-egress`) inserts the real value.

**They are available to us.** The hosted guides mark these credentials as unsupported with self-hosted sandboxes, but that remark applies to the hosted service. A self-hosted server accepts them when its egress gateway is on. Follow the "Add a credential" guide, and expect additional rules from our server.

**Field names differ by SDK.**

- C# and Go: `Networking`, `AllowedHosts`, `InjectionLocation`.
- Java and PHP: `networking`, `allowedHosts`, `injectionLocation`.
- JSON: `networking`, `allowed_hosts`, `injection_location`.

**Always send the injection location.** The server treats it as mandatory and accepts only `{"header": true}` in JSON. The gateway places a secret in a request header and nowhere else, so a URL or a request body never receives the real value.

**Route errors to the right owner.**

- A `400` comes from the server when a create request violates one of its rules. The message names the field, so the team that wrote the calling code should start there.
- A `403` comes from the gateway when an agent's command targets a host that is missing from `egress.allowed_hostnames`. Whoever maintains that list should review it.
- A `503` on every request, on Kubernetes, probably means that the cluster's network is rewriting pod addresses. That belongs with the people who run the cluster.